**Whether tags or current files decide a local dependency's version**

What Claude Code installs for a constrained plugin dependency from a folder on disk depends on whether that folder is a git repository. If it is one, the git tags in it are matched against the version range, as with a hosted marketplace repository. If it isn't, no tags exist, and the dependency comes from the files in the folder as they are at that moment. This rule covers marketplaces added as a local folder path, and plugins that the marketplace points to by a relative path.